**I'd like my `confirm` function to block Claude from clicking "Buy" on the desktop. How do I see what's under the cursor?**

`confirm` isn't given that. For the computer toolset, in beta in Claude's Python and TypeScript SDKs, this approval callable gets the tool and its input, and the screen isn't included. A tool name plus a point can't reveal what clicking there does. A purchase arrives as an ordinary `left_click`, `type` or `key` call.

Gate by tool instead. The tool's name is `context.member` in Python and `ctx.member` in TypeScript. Decide which tools need a person's approval from the applications Claude can reach on that desktop, and include the click tools if a click could have real effects.